Workload Identity Federation (WIF), which replaces static API keys on the Claude Platform with short-lived credentials, is presented by Anthropic as fitting organizations of very different sizes. Anthropic's examples are a two-person startup running GitHub Actions and an enterprise with detailed credential policies. In both cases, the organization can authenticate with the Claude Platform the same way it authenticates with the rest of its stack.